**Q: I've built several OAuth integrations before. In the Zoom plugin for Claude, isn't `ZOOM_ACCOUNT_ID` the value I set for user-level OAuth so the callback works?**

No, that key belongs to a different type of OAuth. According to the OAuth environment variables reference in the partner-built Zoom plugin (in Anthropic's knowledge-work-plugins repository), `ZOOM_ACCOUNT_ID` is required for Server-to-Server OAuth, abbreviated S2S, and is used for the account-level token grant. You get it from Zoom Marketplace, in the Server-to-Server OAuth app credentials. The key you are thinking of is `ZOOM_REDIRECT_URI`, which the reference requires for user-level OAuth and uses as the authorization code callback.